After an internal hackathon, a company that sells gym-scheduling software is left with clutter in Claude Platform on AWS, the Claude API that Anthropic operates through AWS accounts. One experiment deserves a proper name, several should be put away, and a winning idea needs a fresh home.

Each of these is a workspace, the region-bound container that API requests target, and there are three places to create, rename, or archive one:

- the **Workspaces** page in the AWS Console
- the Admin API workspace endpoints
- the **Workspaces** page in the Claude Console, with the Admin role only

An engineer who signs in to the Claude Console with the Developer role would therefore turn to the AWS Console or the Admin API. When she creates the new workspace, it is bound to the AWS region of the endpoint she calls.